# Why output token counts live on the result message in the Claude Agent SDK

An application that measures spend with the Claude Agent SDK has three complications to handle: the output count on assistant messages is a placeholder, failed conversations still consume tokens, and cached tokens are priced differently from ordinary input. The first complication comes from timing.

A `query()` call streams assistant messages while Claude works, and result messages when turns end. Claude Code assembles each assistant message from the usage that the API reported at `message_start`, the moment the response began. The response had not been generated at that point, so the message's `output_tokens` is not the final count. A single API response can also be split into several assistant messages, and all of them repeat the same placeholder. Adding these values together produces a wrong total.

The true output count arrives from the API when the response ends, and Claude Code adds it to the result message. Two fields on the result expose it, and they accumulate differently:

| Field | Coverage | How to combine results |
|---|---|---|
| `usage.output_tokens` | Main loop, for that result's turn only | Add the values across the call's results |
| `modelUsage` (TypeScript) or `model_usage` (Python) | Per model, including subagents | Treat it as a running total, like `total_cost_usd` |

Suppose one call emits two results whose `usage.output_tokens` values are 400 and 150. The main loop produced 550 output tokens. The per-model map on the second result is already cumulative, so adding it to the first result's map would count the first turn twice.

The dollar figures on a result, `total_cost_usd` and the per-model `costUSD`, are client-side estimates and not authoritative billing data.